A food bank's volunteer developer wants to test a public plugin repository before connecting it. He copies the address of a branch page from his browser, `https://github.com/example-org/claude-plugins/tree/main`, adds a `branch` field for good measure, and gets `400`.

Each of those choices is an error on `validate_repository`, the endpoint in the Claude Enterprise Plugins API that reports what a synchronization would do. `repository_url` must look like `https://github.com/{owner}/{repo}`, with or without `.git`. The branch goes in `ref`, and no other body field is accepted.

```python
client = anthropic.Anthropic()

report = client.organization.plugin_marketplaces.validate_repository(
    repository_url="https://github.com/example-org/claude-plugins",
    ref="main",
)
```

That Python SDK call needs the `read:plugins` or `write:plugins` scope. A `400` also follows if the URL is missing, exceeds 2,048 characters, carries credentials, names another host or uses a port other than 443 or 80, or if the body is not a JSON object.